A 30-minute wait for answers is the experience Anthropic's case study contrasts with instant responses personalized to a customer's full context and history. The case study also says that customers who need a human reach an agent whom AI assistance has better equipped, so they avoid being transferred or explaining themselves again. These are the end-customer outcomes it attributes to Amazon Q in Connect, which uses Claude.